The agent-building methodology of Anthropic's forward deployed engineering (FDE) team has five phases and 13 steps. Phase 1 is Prioritize the use case, Phase 2 is Discover and design, and Phase 3 is Build, evaluate, and prove it in production. Phase 4 is Go live, and Phase 5 is Sustain. The steps form a build loop: a use case moves through them and out to Sustain, and each new use case starts again at Step 1 on the same platform.